**Troubleshooting `ant` CLI admin sessions**

These entries assume the Claude Platform `ant` CLI was signed in for organization management under a profile (a named, stored sign-in) called `admin`, with its token exported:

```bash
ant auth login --profile admin --admin
export ANTHROPIC_AUTH_TOKEN=$(ant auth print-credentials \
  --profile admin --access-token)
```

**The login fails with `This organization doesn't allow signing in without an API key`.**
Run the commands again, swapping the flag:

```bash
ant auth login --profile admin --scope "org:admin"
export ANTHROPIC_AUTH_TOKEN=$(ant auth print-credentials \
  --profile admin --access-token)
```

Expect a narrower token: organization management works with it, and calls to Claude do not.

**Requests are using the API key and not the admin token.**
Check whether `ANTHROPIC_API_KEY` is still set. While it is, both the SDK and the CLI authenticate with the key and pass over `ANTHROPIC_AUTH_TOKEN`. Run `unset ANTHROPIC_API_KEY`. After that, calls from this shell carry the exported token regardless of the active profile.

**Commands worked earlier and now return 401.**
The exported token has a short life, and nothing refreshes the copy held in the environment variable. First repeat the `export` command, which fetches a new token if the previous one has expired. Should the 401 responses continue, sign in again with exactly the `ant auth login` command you used before, whether with `--admin` or with `--scope "org:admin"`, and then export once more.

**No browser is available on the remote host.**
`ant auth login` normally opens a browser for OAuth against the Claude Console. Pass `--no-browser` where none is available. The CLI then prints the authorize URL, and you paste the returned code at the terminal. The credentials are stored under `$ANTHROPIC_CONFIG_DIR`.